About 5 minutes normally, and 1 hour at most while Anthropic's token check has an outage: these are the windows in which existing tunnel connections can outlast a revocation in Claude Enterprise MCP tunnels. The delay concerns only connections that were already open, because new ones are refused. Both figures describe what happens after an Owner selects **Revoke** on a connect token.